**Setup token plus plain `kubectl apply` for the MCP tunnel stack: supported?**

No. When you deploy the Claude Enterprise MCP tunnel stack with `kubectl apply`, or with Kustomize, the certificate option has to be **Your own server certificate**. You create a dedicated certificate authority (CA), and you issue and renew the proxy's server certificate yourself. Neither the setup token nor the **Your own CA** option works for those two methods.

A second restriction depends on topology, not tooling. If several clusters share one CA, the setup token is out again, and you choose between **Your own server certificate** and **Your own CA**. With either of these, the Owner skips creating a setup token in claude.ai.